**Since moving to `anthropic` 1.x in Python, my Bedrock streams have one less kind of event in them. What happened to it?**

The 1.x SDK changed how it handles unfamiliar events when streaming from Bedrock. An event whose type the SDK does not know used to be yielded to your loop; now it is skipped. The only known case is the `amazon-bedrock-invocationMetrics` frame, which carries invocation metrics, so that is almost certainly the event you no longer see.

Whether it matters depends on what you did with the frame. Code that filtered it out has nothing left to filter and can be deleted. Code that read the metrics loses them on 1.x.